**Q: Which fields does a managed MCP server entry need before I switch on Windows sign-in (Auto-connect) in Claude Desktop?**

An entry set to **Bring your own client** with **Auto-connect** (`oauth.autoConnect`) on needs three things, and Claude Desktop doesn't load the entry if one is missing:

1. **Client ID**
2. One of these: **Tenant ID**, a single **Authorization server** entry, or **Authorization URL** together with **Token URL**
3. **Scope**

The scope has to include `openid`, unless the sign-in flow is the OS identity broker. Some identity providers send the user name or email address only when `profile` or `email` is requested; if yours works that way, add that scope as well. The switch works on Windows devices with Claude Desktop 20.10192.0 or later.